**`client.messages.create` on an `AnthropicFoundry` client**

`client.messages.create` sends a request to Claude and returns a message. With Foundry and the Anthropic Python SDK, the `client` is an `AnthropicFoundry` object, which in the basic API-key setup is built from `api_key` and `resource` (the name of the Foundry resource). The call below passes three arguments: `model` set to `claude-sonnet-5-6`, `max_tokens` set to 1024, and a `messages` list holding one user turn.

```python
from anthropic import AnthropicFoundry

client = AnthropicFoundry(api_key="...", resource="my-resource")

message = client.messages.create(
    model="claude-sonnet-5-6",
    max_tokens=1024,
    messages=[{"role": "user", "content": "Hello!"}],
)
```